Weigh the permanent gap before disabling Anthropic's Compliance API: whatever activity and transcripts are missed while it is off can never be brought back. An organization that accepts this returns to the place where the API was first enabled. The control there, the same **Compliance API** toggle from setup, is what turns it off. Claude Console organizations that have Enterprise Frontier Safeguards can't make this change on their own.